An ML engineer at a health-tech company has been asked to prototype a research agent. Her plan so far is to hand-write a wrapper for each scientific database the agent should reach, and the list keeps growing.

The ToolUniverse integration with Claude addresses this kind of work. For data scientists, ML engineers, and platform and infrastructure engineers, it offers three things: domain-specific tools without custom development, rapid prototyping of AI agents for science, and a way to bring scientific data into ML workflows. ToolUniverse standardizes tool use, letting agents discover and run tools through local Python functions and remote services served through MCP. She can install it as a desktop extension in the Claude Desktop App (Settings > Extensions > "Browse extensions" > "ToolUniverse" > "Install") or follow the ToolUniverse guide for Claude Code.